**Q: I'm new to federated auth. If my service has no API key, what does it actually show Anthropic to prove who it is?**

Under Workload Identity Federation for the Claude API, your service presents a JWT (JSON Web Token) signed by your identity provider. Anthropic checks that JWT against trust rules that you set up in the Claude Console. When the check passes, Anthropic hands back a short-lived Anthropic access token. That token is bound to a service account, which is a named, non-human identity in your Anthropic organization. Two tokens are therefore involved: the provider's JWT that your workload sends in, and the Anthropic access token that it receives in exchange.